**Async tools and the two loops that cannot drive them**

Async tools on the Claude Messages API are tools whose calls can still be running when a response ends, with the result sent once it is ready. Neither common way of running tools supports them. The SDK tool runner, which automates tool execution, has no async tool support, and neither does the basic hand-written `tool_use` loop. That loop stops at the first response whose `stop_reason` is anything other than `tool_use`, a moment at which a call may be unfinished. Applications that use async tools must build a loop designed for them.